**`client.beta.sessions.events.send` for tool confirmations (Python)**

`client.beta.sessions.events.send` is the Python SDK method that delivers a `user.tool_confirmation` to a Claude Managed Agents (beta) session. It takes the session ID and an `events` list. The first call below approves a waiting tool call. The second denies another one and explains the reason through `deny_message`.

```python
client.beta.sessions.events.send(
    "sesn_011CZkZAtmR3yMPDzynEDxu7",
    events=[
        {
            "type": "user.tool_confirmation",
            "tool_use_id": "sevt_011CZkZbMpR8aS3Wtv5Yq2Ln",
            "result": "allow",
        },
    ],
)

client.beta.sessions.events.send(
    "sesn_011CZkZAtmR3yMPDzynEDxu7",
    events=[
        {
            "type": "user.tool_confirmation",
            "tool_use_id": "sevt_011CZkZcNqT9bT4Xuw6Zr3Mo",
            "result": "deny",
            "deny_message": "Do not create issues in the production project. Use the staging project.",
        },
    ],
)
```